Zoom webinar scopes are the OAuth permissions for webinars, and the Zoom plugin for Claude in anthropics/knowledge-work-plugins lists them in its scopes reference. Admin scopes extend access to all users in the account.

| User scope | Admin scope | Allows |
|---|---|---|
| `webinar:read` | `webinar:read:admin` | View webinar details |
| `webinar:write` | `webinar:write:admin` | Create and update webinars |
| `webinar:master` | `webinar:master:admin` | Full webinar access |